Passing the token threshold is not enough on its own to make the Claude API remove old tool results. The conversation must also contain more tool uses than the number being preserved. Once both are true, the server swaps all results except the newest ones for placeholders, and the context shrinks. The threshold is the `trigger` setting, the preserved count is `keep`, and both belong to the context edit `clear_tool_uses_20250919`, available under the beta `context-management-2025-06-27`.